**The agent README template in anthropics/agent-sdk-workshop**

`extend/_template/README.md` is a fill-in template in the anthropics/agent-sdk-workshop repository, used to document a new workshop agent. Its first line is a title placeholder that the author replaces with the agent's name. Directly beneath the title comes a single sentence covering two things: what the agent does and who it is for.

```markdown
# [Agent Name]

One-sentence description of what this agent does and who it's for.
```